**I was about to build a dashboard plotting our Claude API rate limit usage across the week. Does the Console already have something like this?**

It does, so check there first. Anthropic launched rate limit charts on the Usage page of the Console on September 5, 2025. The charts let you monitor two things over time: your API rate limit usage and your caching rates. That covers the trend view you were planning, plus a picture of caching that you would otherwise have to assemble separately. The Console was renamed from Anthropic Console to Claude Console on September 16, 2025 and is at platform.claude.com.